**The Shutterstock plugin for Claude has separate tools for images, video and audio, right?**

No, the Shutterstock listing in the Claude Marketplace on claude.com names a single tool, `search`. It is the only entry under the listing's "Tools" heading, and no tool there is named for a particular kind of media. The listing's description is broader than that one name might suggest: it says the plugin lets users search and download premium images, videos, music and sound effects for any project. So four media types appear in the description of the Shutterstock plugin, while its tool list contains just `search`.